**What LetsFG shows for hotels**

The LetsFG plugin for Claude, which finds and books hotels as well as flights, lists five kinds of information for a hotel: photos, reviews, breakfast, free cancellation and the total the user pays. Its Claude marketplace listing sets these out under the line "Hotels: the same room, for less." LetsFG also states that a displayed price is the full amount charged.